**Is it right that the ip-legal takedown skill looks at more than fair use when it assesses a takedown we received?**

Yes. Fair use is one of five questions that respond mode of the takedown skill in Anthropic's claude-for-legal ip-legal plugin asks. It checks whether you have a license, which may be negotiated, implied, Creative Commons, a prior settlement or an assignment. It walks the *Lenz* four factors for fair use, honestly, since that analysis is for your side rather than for the response. It asks whether the notice is defective. It asks whether the host complied with §512(g) by giving notice and an opportunity to counter. Finally, it asks whether the sender is a troll, meaning someone with a repeat pattern of overbroad takedowns on that platform.